**Where do I point Claude for Government at our own OpenTelemetry collector? I have a gRPC listener ready.**

Use the **Telemetry endpoint** setting on the **Config** page of the admin portal, but a gRPC listener won't receive anything. Claude for Government products send OTLP over HTTP, not gRPC. Enter only the collector's base address, because each product adds its own paths:

```
https://otel-collector.example.gov:4318
```

The setting applies to all products. It starts out empty, and an empty value turns telemetry off. Check your network routes as well: telemetry travels directly from members' devices to the collector, so the collector has to be reachable from the networks those members are on.